**Q: Can I create a Claude Tag Bundle from code with the Anthropic C# SDK? I'm on 13.21.0.**

You need to upgrade. Support for creating and renaming Claude Tag Bundles was added in version 13.25.0 of the Anthropic C# SDK, released on 2026-12-22. That release also added support for Claude Tag Bundle credentials and domains.

The version you're on, 13.21.0 (2026-12-14), did include one Claude Tag Bundle change: it added read-only repositories to them. Before moving to 13.25.0, check whether any library you depend on reads `StopDetails` on a beta message. Such a library must be rebuilt if it was built against an earlier SDK version, or it throws `MissingMethodException`.